**Q: Our Claude Code terminals use our own provider through the Enterprise Admin Console, yet I see traffic to `platform.claude.com`. What's that for?**

That traffic belongs to the developer's sign-in to your Enterprise Admin Console organization. Claude Code in the terminal sends the sign-in's own tokens to `platform.claude.com` for three purposes: to complete the sign-in, to renew it, and to end it.

It is one of the exchanges that the terminal has with Anthropic for the sign-in and your settings. Another is the settings download, which goes to `api.anthropic.com`. While the terminal uses your connection, model requests and their content go to your provider or gateway, or to the provider's base URL if you set one.